Locating every provision in a Word document that touches one theme takes more than matching keywords. Semantic navigation is the Claude for Word capability that handles this job. When the need is a direct question instead, such as "What's the liability cap and is it mutual?", the same add-in replies with clickable section citations that lead to the passage it refers to. Both capabilities come with Claude for Word on Pro, Max, Team, and Enterprise plans.